**Finding evidence that the time limit stopped a Claude Desktop remote server**

Suppose Claude Code engines on a Linux SSH host ended while Claude Desktop was disconnected, and you want to know whether the unattended time limit from `/etc/claude-desktop-ssh/settings.json` was responsible. The device's remote server records that event in its log under `~/.claude/remote/run/`. If the device has reconnected since, search `remote-server.log.old` rather than `remote-server.log`. The text that marks a server ended by the limit is `nobody has used this helper`. This limit works with Claude Desktop 6.6395.0 or later.